At a nonprofit, the volunteer coordinator Amara manages the Asana account and has been asked for a token so that Claude can file tasks for the events team. Her quick plan is to generate one from her own seat, which can see fundraising, hiring and every other project. She also wonders whether the advice changes with the organization's Asana plan.

For the Claude Tag Asana connector the advice is the same on every Asana plan: create the personal access token from a dedicated Asana seat for Claude, and give that seat access to only the projects and teams Claude needs. Amara therefore sets up a separate seat, adds it to the events team's projects alone, and creates the token from there, following Asana's guide at developers.asana.com/docs/personal-access-token. That token goes into the **Claude's personal access token** field of the connect form.